**Separating a pattern from a passing remark in scorecards**

One interviewer's offhand comment and an observation repeated on several scorecards are different kinds of evidence, and a hiring panel's brief should not give them equal weight. When Claude Cowork writes an interview debrief brief, the prompt can force that distinction by asking it to weigh what the interviewers reported. The wording that does so asks which signals are "strong versus anecdotal."